Anthropic-managed storage and customer-owned storage lead to different setups for a customer-managed key (CMEK), the key from your own key management service that encrypts your Claude Platform data. With Anthropic-managed storage, selecting the key for the workspace and saving completes the job. With customer-owned storage, there is a step that comes before attaching the key: connect a storage destination to your organization under **Storage destinations**.